So that answers about company data reflect how a business actually operates, its data team can review and certify the business context that an agent has learned. That context covers the company's systems, metrics, business rules and fiscal calendar. This arrangement of learned context and data team certification is claimed in the Claude marketplace listing for Coefficient SuperAgent.